A desktop support technician gets a ticket from a portfolio manager who wants bond and currency analytics from the firm's data vendor available in Claude. The technician needs the setup step and must confirm what access to arrange first.

The request is for the LSEG Financial Analytics Plugin, a partner-built plugin in Anthropic's `anthropics/financial-services` repository. It installs with one command:

```
claude plugins add LSEG
```

Installation is not the only requirement, because the plugin's workflows run on LSEG financial data and analytics. Two things must also be in place. The first is access to the LSEG MCP Server with valid credentials. The second is LSEG data entitlements for the relevant product offerings. The technician therefore confirms that the manager has working credentials and is entitled to the LSEG products involved, then runs the install command.